A prompt may say to search the web or query a connector even though a run was launched without any outside source. The instruction for that case is to turn to the project files instead and record whatever they lack as a gap. Sub-agents learn that they are in this position from a project-files-only note at the start of the prompt, which appears alongside the usual note on the local source library. Anthropic's Clinical Trial Forecast skill handles files-only runs this way.